**The three components of list cost**

List cost, in Claude Managed Agents (beta), is what a session budget gets compared against. The platform builds this running dollar total from three things, all at public list rates:

* model tokens, priced at the list price of each model that served them
* web searches, at $10 USD per 1,000 searches
* session running time, at $0.08 USD per hour

Tokens are thus only one part of what moves a session toward its spend cap.